Participants in the Development Partner Program should know what ends their Claude Code data sharing. The trigger is turning off the review that an Anthropic team performs on safety monitoring findings, called Anthropic Human Review, and the sharing then stops organization-wide. That review gets turned off whenever Enterprise Frontier Safeguards (EFS) is enabled on a Claude Platform workspace, so enabling EFS on a single new or existing workspace is enough to cause it.